**The credential in an Agent Proxy check**

Each check (a description of a request, sent ahead of forwarding) from Claude Code's self-hosted Agent Proxy to Anthropic carries the session's credential. One case differs: if that credential works only through the proxy, the check carries the Anthropic token that the proxy keeps for it instead. An Anthropic token is a runner or session token that the Anthropic API accepts directly.